**Question:** Hi all, I'm writing onboarding notes for teammates who'll use the `ant` command-line tool with Claude, and I want a complete list of the profile settings they can change by command. What are they?

**Answer:** `ant profile set` has six writable keys:

- `workspace_id`
- `base_url`
- `organization_id`
- `scope`
- `client_id`
- `console_url`

Each is written the same way, key first and value second, with `--profile` naming the profile (the CLI's stored sign-in and its settings):

```bash
ant profile set workspace_id wrkspc_01... --profile other-ws
```

One warning belongs in your notes. Writing `workspace_id` records the target workspace in the profile config, but credentials issued earlier are not rebound. Teammates must run `ant auth login` again under that profile to mint a token for the new workspace.